# Troubleshooting: cancelling a Claude plan bought on a phone

**Situation:** You subscribed to Claude Pro, Max, or Ultra through Claude for Android or Claude for iOS, and you aren't sure where to cancel. You may also have removed the app already.

**Cause:** Mobile subscriptions are managed on the device. A plan bought through Claude for Android has its subscription and payment handled directly on the Android device, and a plan bought through Claude for iOS has them handled directly on the iOS device.

**Fix when Claude for Android is still installed:**

1. Open the side menu.
2. At the bottom, tap the gear, or your initials or photo.
3. Tap "Billing."
4. Tap "Manage subscriptions."
5. Follow the prompts in Google Play to cancel.

**Fix when the app is no longer on your device:** You can unsubscribe by following the app store's own instructions.

- On Android, use the Play Store resource titled "Cancel, pause, or change a subscription on Google Play."
- On iOS, use the App Store resource titled "If you want to cancel a subscription from Apple," at support.apple.com/en-us/118428.

**Timing to watch:** The same deadline holds on iOS and on Android. To avoid a charge for the next billing period, complete the cancellation at least 24 hours before your next billing date.